Sending only spaces, tabs, or newlines into a live Agent SDK session, or into a Claude Code run started with `--input-format stream-json`, doesn't break the session. Claude Code skips the model call and finishes the turn, leaving the session ready for a message with visible text. A program can spot the refusal in the turn's result text or in an informational message, both reading `Blank prompt — the message was only whitespace, so nothing was sent to the model.`